**Getting at the pixels of a raw video frame in the Zoom Video SDK for Linux**

Code that works on raw I420 video may want the Y, U and V planes separately, or the whole YUV buffer in one piece. The Zoom Video SDK for Linux supports both approaches. Per-plane access uses `GetYBuffer()`, `GetUBuffer()` and `GetVBuffer()`. Whole-buffer access pairs `GetBuffer()` with `GetBufferLen()`. For the optional alpha channel there is `GetAlphaBuffer()`. The Zoom plugin's API reference (anthropics/knowledge-work-plugins) lists all of these methods on the class `YUVRawDataI420`.

```cpp
virtual char* GetBuffer() = 0;           // Full YUV buffer
virtual unsigned int GetBufferLen() = 0;
virtual char* GetYBuffer() = 0;
virtual char* GetUBuffer() = 0;
virtual char* GetVBuffer() = 0;
virtual char* GetAlphaBuffer() = 0;      // Optional alpha channel
```